A chatbot builder for dental clinics lets office managers paste a rough instruction and get back a polished, reusable version. In September 2026 that step returns errors, although nobody has changed the code.

The step calls the Claude API's experimental prompt tools APIs, which generated, improved and templatized prompts:

```
/v1/experimental/generate_prompt
/v1/experimental/improve_prompt
/v1/experimental/templatize_prompt
```

On July 17, 2026, Anthropic announced that all three endpoints would be retired on August 17, 2026, along with the legacy Workbench in the Claude Console. The announcement stated that requests to them would return an error after removal, which matches the symptom.

Retrying doesn't address a retired endpoint, and switching from one of the three to another doesn't either, since they shared a retirement date. The team needs to take these calls out of the product.